Which model generated a given output? A hillclimb `state.json` (claude-api skill eval reports, schema v2) can answer that for each repetition of each eval case. The model id is read from the response and saved as a string on the repetition's record, beside its scores. The place for it is the `model` field of `RepResult`, which may be omitted because it is optional.